**Q: Our pre-flight cost check calls the token counting endpoint once per request. Is that number complete now that we use the advisor tool?**

It leaves the advisor out. For a Claude request with the advisor tool (beta), token counting returns only the input tokens of the first iteration of the executor, the model handling the request. The stronger advisor model's tokens aren't included, and neither are later executor iterations. For a rough advisor figure, count the same messages again with `model` set to the advisor model. In Python:

```python
client.beta.messages.count_tokens(
    model="claude-opus-5-6",
    messages=messages,
)
```

Here `messages` is the list from your request. Treat the result as an estimate. The actual per-iteration breakdown arrives after the request in `usage.iterations`, where `advisor_message` entries are billed at the advisor model's rates.